**Asana's `/workspaces` endpoints**

`GET /workspaces` in the Asana REST API lists the workspaces and organizations that the caller belongs to. `GET /workspaces/{workspace_gid}` returns a single workspace, and its `is_organization` field distinguishes an organization from a bare workspace. `GET /workspaces/{workspace_gid}/users` lists the members of a workspace. The reference in the asana-api skill of Anthropic's asana plugin (anthropics/claude-tag-plugins) describes these three reads.

```
GET /workspaces
GET /workspaces/{workspace_gid}
GET /workspaces/{workspace_gid}/users
```